**Runbook: a three-step data job with Claude's code execution tool (Python)**

This job cleans a dataset, enriches it from the web and exports a report, using one Claude API request per step. Code execution is a server-side tool, so Claude's code runs in a sandboxed container on Anthropic's infrastructure.

**Before starting.** The enrichment step uses web search dated `_20260209` or later. Declare code execution as `code_execution_20260120` or later, because the API rejects older code execution versions in that company.

**After step one.** Read `container.id` from the response and store it. Pass it with the second and third requests so that they run in the same container and find the cleaned file. Files carry over on reuse; Python variables carry over when programmatic tool calling is used.

**After every step.** Find each `bash_code_execution_tool_result` block and inspect its `return_code`, the field that indicates whether the code succeeded or failed. Do this before launching the next request, which depends on the earlier output.

**When saving the report.** A downloaded file's name may contain directory components that lead outside the folder you intended, which is a path traversal attack. Always strip them first, and keep downloads in a directory reserved for them:

```python
import os

OUTPUT_DIR = "job_output"

def save_download(filename, data):
    os.makedirs(OUTPUT_DIR, exist_ok=True)
    safe_name = os.path.basename(filename)
    with open(os.path.join(OUTPUT_DIR, safe_name), "wb") as f:
        f.write(data)
```

Where the language offers `path.basename()` instead, apply it at the same point, before anything is written to disk.